`AWS_REGION` is an environment variable that must be set when a C# application uses version 0.14.1 of the `Anthropic.Bedrock` package to call Claude on Amazon Bedrock's `bedrock-runtime` endpoint. This version of the Anthropic C# SDK package can't use the region stored in the AWS configuration file.

```bash
dotnet add package Anthropic.Bedrock --version 0.14.1
```

A second constraint applies if the same project references the `Anthropic` package too: that package has to remain below version 13.